**`auto` permission mode in Claude Code**

`auto` is the Claude Code permission mode that runs without routine prompts. Actions still get a review: before things such as shell commands and network requests run, a background classifier checks that they align with what the user requested. The classifier reviews these actions in place of the user. Like the other permission modes, `auto` determines how Claude Code approves tool calls.